`ThreadPoolExecutor` is one way to start a background compaction request (beta) with the Claude Python SDK. The program records the message count, submits the summary request on a copy of the history, and moves to the next turn without waiting. Here `client` is an `anthropic.Anthropic()` instance and `SYSTEM` is the system prompt:

```python
executor = ThreadPoolExecutor(max_workers=1)

sent = len(history)
pending = executor.submit(
    client.beta.messages.create,
    model="claude-opus-5-6",
    max_tokens=16000,
    system=SYSTEM,
    betas=["compact-2026-09-04"],
    messages=history.copy(),
    compaction={"type": "summarize"},
)
```